**Taking a service account out of a workspace**

Ending a service account's membership in a workspace means sending the Claude API a DELETE request with two path values, `{workspace_id}` and `{service_account_id}`.

```
DELETE /v1/organizations/workspaces/{workspace_id}/service_accounts/{service_account_id}
```

An Admin API key cannot authorize the removal, which calls for an OAuth access token holding the `org:admin` scope. The operation that performs it is Delete Service Account Workspace Member.